Before following any instructions, a user should work out how their science tool reached them and where they launch it, because those two details identify the product when the name on screen does not. The closed standalone desktop app and the current version in Claude both display "Claude Science". The answer also decides what to read, since the two are documented separately.